**I added `X-Api-Key` as a custom header for our gateway, yet `ant` still sends `Authorization` alongside it. How do I send only the first?**

Unset both `ANTHROPIC_API_KEY` and `ANTHROPIC_AUTH_TOKEN`. The `ant` CLI normally places your Claude API key in the `Authorization` header, so a gateway that wants `X-Api-Key` takes two steps: clear those two variables, and supply the key as a line in `ANTHROPIC_CUSTOM_HEADERS`, the variable for extra HTTP headers (latest version of `ant` required).

```bash
unset ANTHROPIC_API_KEY ANTHROPIC_AUTH_TOKEN
ANTHROPIC_CUSTOM_HEADERS="X-Api-Key: <key>" ant models list
```

Watch for `--profile`. A command that uses a named profile ignores the `X-Api-Key` line unless you pipe a key or token to it. The variable is also ignored on Claude Models on Google Cloud (Anthropic managed).